Carta has a listing on the Claude marketplace, at claude.com/marketplace/plugins/carta, where it appears as an integration that can be added to Claude through an "Add to Claude" link. The listing describes Carta in one line as "the connected ERP and legal platform for private capital." ERP is short for enterprise resource planning. That description is the listing's own wording, and it appears directly beneath the Carta name.